**We're about to delete Claude Code's managed settings from our laptops as part of moving to the Enterprise Admin Console. Some people use Code sessions inside Claude Desktop. Does this touch them at all?**

Yes. Once the Claude Code managed settings are gone from a computer, their rules stop applying in Code sessions in Claude Desktop as well. The exception is a rule that a field on the console's **Desktop 3P** pages sets.

The Claude Desktop version matters for the rest. On Claude Desktop 19.56994.0 or later, restrictions in the JSON on the console's **Claude Code** page also keep applying in Code sessions. Before removal, check which rules are covered by a **Desktop 3P** field or by the JSON on a new enough version.